# Troubleshooting: a Sonnet model is missing from EFS support on Google Cloud

**Symptom.** A team offers Enterprise Frontier Safeguards (EFS) to its customers on Google Cloud and plans to serve them Claude Sonnet 5.6. The model doesn't appear among those supported for the team's platform. EFS for customer traffic is the beta arrangement in which eligible customers use supported models with safety data in a bucket held by the serving company or the customer.

**Likely cause.** Two Google Cloud platforms have nearly the same name and different model lists. The team is probably on the Google managed one.

- Claude Models on Google Cloud (Google managed) supports just three models for EFS customer traffic: Claude Fable 5.2, Claude Fable 5.1 and Claude Fable 5.
- Claude Models on Google Cloud (Anthropic managed) shares its list of 16 models with the Claude API. That list covers Fable, Opus, Sonnet and Haiku.

On both, support is in beta on the Messages API.

**Check.** Confirm which variant the team uses by the words in parentheses, Google managed or Anthropic managed.

**Resolution.** Two options exist. To keep Sonnet, use the Anthropic managed variant or the Claude API, where Claude Sonnet 5.6, Claude Sonnet 5.5, Claude Sonnet 5 and Claude Sonnet 4.6 are supported. To stay on the Google managed variant, switch the EFS traffic to a Fable model. Claude Fable 5.2, Claude Fable 5.1 and Claude Fable 5 are also on the Claude API and Anthropic managed list, so all three are covered on either Google Cloud variant.